# Worked example: taking a Red Team Access product to general availability

A vendor in the Anthropic Cyber Defender Program has a Constrained Offering whose Offering Approval states the Red Team Access tier. Because that tier is above Defense Access, the product is an Offensive Constrained Offering, and version 1.0 of the Program Requirements (effective November 16, 2026) calls for both a threat model and a penetration test.

The team first writes the threat model, which only offensive offerings need. It identifies the reasonably foreseeable ways a Program Model could be misused through the product, among them compromise of credentials capable of invoking the model and use for purposes that are not cyber-defensive. Each vector is mapped to preventive and detective controls. The team schedules an update at least once a year and before any material change, and includes the document with each submission to Anthropic.

Next comes the test. The engineers who build the product cannot serve as testers, so the vendor chooses between a qualified independent third party and an internal red team independent of them. Anthropic provides the scope, and it expressly includes attempts to gain unconstrained model access. Suppose the test finds one Critical and two High vulnerabilities. All three must be remediated before general availability, and the same rule holds before any later material change. Anthropic receives the executive summary, all in-scope findings and evidence of remediation ahead of launch. A Defensive Constrained Offering under a data retention exemption would need this same test.

After launch, a bug bounty report arrives. It is remediated under the vendor's documented vulnerability management program, which every Constrained Offering must maintain consistent with industry standards, and which also handles findings from scans and subsequent testing.